An orchard's harvest-planning agent keeps spreadsheets in its working folder between visits that can be weeks apart. Preparing to go back one version, the developer edited a single config file and left a retention value exported in her shell from an earlier test.

Both details matter for a Docker Compose rollback of self-hosted Claude Managed Agents. Idle cleanup, which deletes an idle session's `/workspace` files, has a default limit of 7 days when `.env` has no line for it. After noting any value in the new `.env`, she puts this line in the old and the new `.env` alike:

```
CMA_SANDBOX_WORKSPACE_KEEP=0
```

It's safe even on a release without idle cleanup. A value in the terminal overrides that `0`, so before the redeploy she also runs:

```bash
unset CMA_SANDBOX_WORKSPACE_KEEP
```